**The algorithmic breakthrough behind large language models**

Data and computing power were not the only things that led to Claude and other large language models (LLMs). Progress in algorithms played a part as well, alongside vast training datasets and powerful computing. When the question is which algorithmic breakthrough helped bring LLMs like Claude about, the example that Claude Academy teaches is the transformer architecture.